**What `reclaim_older_than_ms` measures**

`reclaim_older_than_ms` is a time window in milliseconds. When a work item in a self-hosted environment's queue has been claimed but no acknowledgment followed within that window, the work poller reclaims the item. The work poller is the Claude Managed Agents (beta) SDK helper that polls the queue and gives your code each claimed session, created with `work.poller()` in Python, `new WorkPoller()` in TypeScript or `environments.NewWorkPoller()` in Go. TypeScript writes the option as `reclaimOlderThanMs`, and Go writes it as `ReclaimOlderThanMs`.